**I put my `skills/` folder inside `.claude-plugin/`, next to `plugin.json`, since that looked like the plugin's home. That's where it belongs, correct?**

It is not. Under the structure rules in Anthropic's create-cowork-plugin skill, component directories such as `skills/` and `agents/` go at the plugin root, not inside `.claude-plugin/`. Move `skills/` up one level so that it sits beside `.claude-plugin/`. The manifest, `.claude-plugin/plugin.json`, stays where it is and is always required. Two more rules apply to a Claude Cowork plugin's layout: create directories only for components the plugin actually uses, so a plugin without agents has no `agents/` folder, and use kebab-case (lowercase with hyphens) for all directory and file names.